**My plugin version upload to Claude returned a 503 with `registration_pending`. I assume it failed completely and nothing was saved?**

That assumption is wrong for this particular code. When Create Plugin Version (`POST /v1/organizations/plugins/{plugin_id}/versions`, in the Plugins API for Claude Enterprise organizations) answers HTTP 503 with `error_code` `registration_pending`, the version was stored. It just isn't usable yet.

What completes it is a later version create on the same Plugin, meaning another call to this endpoint with the same `plugin_id`. In your error handling, check `error.details.error_code` in the response body so that you can tell this stored-but-pending state apart from other failures.